A developer exports a custom host for the Anthropic CLI (`ant`), then runs a command with `--profile <name>` and finds that the custom host was not used. On `ant` 2.17.0 and later this is expected, because the profile flag makes the request ignore the host variable. That variable is `ANTHROPIC_BASE_URL`, one of two ways to override the API host. The other is the `--base-url` flag.